With hundreds of freshly translated files in front of her, a reviewer named Aisha wants each one to state how confident its translation is and how many questions remain open, in a form she can verify.

Anthropic's Claude Code Migration Kit provides that in section 6, "Per-file obligations," of its rulebook template, `templates/RULEBOOK.md`. Every translated file must end with a status trailer:

```
// PORT STATUS: confidence=[high|medium|low] todos=[N]
```

The confidence field takes high, medium or low, and `todos` gives a number. Reviewers check the trailer against the file's actual `TODO(port)` count, those markers being the ones left on deferred decisions. A trailer that undercounts is a finding. If Aisha opens a file whose trailer says `todos=2` and she counts five markers in it, she reports the mismatch as a finding.